An access request in the Claude GitHub App is the route for users who lack the permissions to give Claude access to a private GitHub repository themselves. Sending the request triggers an email notification to the administrators of the user's GitHub organization. The repository can be synced and accessed in Claude once those administrators approve the request.